Claude Tag can work on code in an engineering channel once an admin has connected the team's codebase to that channel. Claude reads the code, writes fixes and opens pull requests under its own account. Each step is reported back into the thread where the bug came up, so the team can follow the work there.